Osman's security team is halfway through assessing Claude's remote agent sessions when a ticket arrives about a combined chat-and-agent experience. He assumes the half-finished assessment goes in the bin and a new one starts from a blank page.

The work carries over. The ticket concerns the new unified Claude experience on Enterprise plans, labeled Chat and Cowork unified in admin settings. In it, a conversation starts as a chat and moves into a Cowork cloud session, an isolated sandbox managed by Anthropic, when a task needs agentic work.

For the security review, most teams examine two components they already know: Claude chat and Cowork in the cloud. A review of Cowork in the cloud that is already underway applies to the unified experience, so Osman's team can continue it and cover Claude chat alongside. The recommended rollout puts this review ahead of the pilot.